The monthly bill is under review at a podcast hosting service. Claude Opus 4.8 handles three jobs there: giving editorial feedback on scripts, writing show notes for free-tier users, and suggesting a category while an episode uploads. All three currently run with the same settings.

The effort parameter, which trades intelligence against token spend, lets each job sit at its own level. Claude Opus 4.8 has three levels below `xhigh`:

- `high` balances token usage and intelligence. It is the minimum for most intelligence-sensitive use cases, so script feedback belongs here.
- `medium` reduces token usage while trading off intelligence, which suits cost-sensitive work such as the free-tier show notes.
- `low` is reserved for short, scoped tasks and latency-sensitive workloads that are not intelligence-sensitive, such as the category suggestion during upload.